**Before I add it, can you tell me everything that ships inside the Windsor.ai for CRM plugin for Claude?**

Besides its Windsor Crm connector, the Windsor.ai for CRM plugin bundles seven skills, four slash commands and one agent. The skills are crm-get-started, crm-insights, crm-manage, gohighlevel, hubspot, pipedrive and salesforce. The first three handle setup, reporting and confirmed changes, and the other four each focus on one CRM. The slash commands are /duplicate-contacts, /new-leads, /pipeline-report and /weekly-crm-summary. The single agent, crm-analyst, takes on multi-step analysis across HubSpot, Salesforce, Pipedrive, GoHighLevel, Zoho CRM and ActiveCampaign.